When a widget that Claude built for your Android home screen fails to load, either give it a tap or have Claude repair it. Claude takes repair requests in the original chat and in the box labeled Tell Claude what to change on the widget's page. The notice that calls for this is "Couldn't load widget," shown by Claude-made widgets in the Claude app for Android (beta; Pro, Max, and Ultra plans).